When Claude asks for a tool that a developer defined, the developer's own code executes it, and the output then goes back to Claude. That sequence of call, execution and returned result is the basic round trip of tool use with the Messages API. Anyone hoping to learn it for the first time will not find it in Claude Academy's "Tool use with the Messages API", because that course begins where a working round trip ends.